The OpenTelemetry span of a call that the API runs can overlap model requests when a Claude Managed Agents session uses async tools. The call's span and a model request can therefore cover some of the same stretch of time. That span remains a child of the turn span in which the call runs. These rules apply to the Managed Agents beta, header `managed-agents-2026-04-01`.